Terms acceptance appears in more than one path connected to Claude API user profiles. Organizations offering zero data retention in promptable offerings on certain models accept terms covering the traffic of their end customers, the customers using Claude through their product or platform. Another offering for end customers also involves accepting terms, which carry its name: Enterprise Frontier Safeguards (EFS).